**Q: Do per-agent web restrictions still count after a move to self-hosted Claude Managed Agents, or does the server toggle override them?**

They still count. Enabling web tools on a self-hosted Claude Managed Agents server makes `web_search` and `web_fetch` available, and from there each agent's own web search and web fetch restrictions decide what that agent can read. This works as it does on the hosted service. Two agents on one server can therefore have different reach. Server-wide limits are a separate layer: if you add settings such as `web_tools.allowed_domains`, they apply to every agent, and the server refuses to save an agent that conflicts with them.